**SEP-2207 backward compatibility**

SEP-2207, the Model Context Protocol (MCP) refresh token proposal created 2026-02-04, is fully backward-compatible. Clients that already request the `offline_access` scope, which asks explicitly for a refresh token, continue to work. Authorization Servers that already check client capabilities continue to work as well. MCP Servers are not required to make any changes. The guidance is additive and does not change existing required behavior.